Valid AWS credentials, a correct workspace, a request of only a few words, and still a rejection: a developer of a knitting-pattern explainer has rewritten her Claude call three ways and receives the same sentence each time.

```
Outbound web identity federation is disabled for your account
```

The cause is an account setting, not her code. When a request reaches the Claude Platform on AWS gateway, the gateway calls `sts:GetWebIdentityToken` server-side to mint a JWT, a token that it forwards to Anthropic. That STS capability, called outbound web identity federation, is disabled by default on every AWS account. Until it is switched on, every request returns the message above, and it is the most common setup error on Claude Platform on AWS.

Enabling it is done once for each account with the AWS CLI:

```bash
aws iam enable-outbound-web-identity-federation
```